On his first afternoon building an MCP server in Python, a computer science student stares at an empty file and wonders which libraries he needs at the top. The complete example server in Anthropic's mcp-builder Python guide, part of the anthropics/skills repository, opens with these five import lines:

```python
from typing import Optional, List, Dict, Any
from enum import Enum
import httpx
from pydantic import BaseModel, Field, field_validator, ConfigDict
from mcp.server.fastmcp import FastMCP
```

`FastMCP` is the MCP Python SDK's high-level framework and creates the server. The four `pydantic` names define and validate tool inputs, `Enum` backs the `ResponseFormat` choice between Markdown and JSON, and the `typing` names supply type hints. HTTP requests go through `httpx`, whose `AsyncClient` suits the guide's advice to use async/await for network calls.